**Q: My manager wants a benchmark citation before we add elapsed-time messages to our Claude Opus 5.5 research agent. What did Anthropic measure?**

Anthropic tested a single Claude Opus 5.5 agent at `medium` effort on DRACO, a set of research tasks, with two changes applied together: the agent was told that time matters, and it saw the elapsed time on every request.

On the typical (median) task, time fell by 47% and cost fell by 60%. The average score was 4.1 points lower.

When you quote these figures, keep the conditions attached. They describe one agent rather than a team, one model at one effort level, and both changes at once. The savings are medians, while the score drop is an average. Check the score on your own tasks before rollout.